**Pairing session transcript: writing the wait for agent outputs (Python SDK)**

Two developers are building a client for a self-hosted Claude Managed Agents server. Outputs are the files that an agent writes under `/mnt/session/outputs`.

**Ines:** The turn has ended and the session is idle. Can we download now?

**Tomas:** Not yet. A session can go idle while the server is still storing outputs. The server announces the end of a turn's copying with a `session.files_synced` event. That event is in preview, may change, and requires `self-hosted-files-2026-12-09` in the `anthropic-beta` header.

**Ines:** I'll set that beta on the client object.

**Tomas:** With the SDK it goes on each call instead. It also belongs only on requests to our server, since the hosted service refuses it. With the client pointed at our server, try this:

```python
client = Anthropic()
session_id = os.environ["SESSION_ID"]
betas = ["managed-agents-2026-04-01", "self-hosted-files-2026-12-09"]
event_types: list = ["user.tool_result", "session.files_synced"]

for _ in range(60):
    events = client.beta.sessions.events.list(
        session_id, types=event_types, order="desc", limit=1, betas=betas
    )
    if events.data and events.data[0].type == "session.files_synced":
        print("Files synced")
        break
    time.sleep(5)
```

**Ines:** Why is `event_types` annotated as a plain `list`?

**Tomas:** The SDK has no type for `session.files_synced`.

**Ines:** And why filter on `user.tool_result` too?

**Tomas:** With `order="desc"` and `limit=1` we get only the newest event of those two types. We repeat until that event is the sync event rather than the last tool result.

**Ines:** Then `while True` would be simpler.

**Tomas:** It could run forever. A turn that changed no outputs never produces the event. Sixty checks, five seconds apart, cap the wait at 5 minutes.